Ben Smith, VP of Engineering at the cybersecurity company Stairwell, made this forecast in Anthropic's Stairwell case study: "The number of attacks is only going to go up and our defenses have to get faster, automated, and better." At the time of the case study, Stairwell planned to expand Claude's capabilities across its platform, aiming for advanced threat detection that is accessible to all security professionals and not limited to seasoned experts.